**What happens after a workload presents its SPIFFE token**

A SPIFFE workload sends its signed JWT identity to Anthropic's token-exchange endpoint to gain Claude API access. Anthropic needs to know who issued the token and which keys signed it. The first answer comes from the `iss` claim, which has to match a federation issuer registered with Anthropic. The second comes from the JWKS (JSON Web Key Set), fetched through the discovery document of the matched issuer. These two steps make up JWT-SVID validation in Workload Identity Federation when the issuer uses `discovery` mode.